**Q: I ran a search on the `VectorIndex` from the "Claude with Amazon Bedrock" course and want to see the matching text. What shape are the results, and where is the chunk?**

The `search` method of that Claude Academy course's custom `VectorIndex` class returns (doc, distance) pairs, which you can unpack in a Python loop. The chunk text is in `doc["content"]`, because it was stored with the metadata `{"content": chunk}` when the embedding was added.

```python
results = store.search(user_embedding, 2)

for doc, distance in results:
    print(distance, "\n", doc["content"][0:200], "\n")
```

For each of the two results, this loop prints the cosine distance and then the first 200 characters of the chunk. Lower distances indicate higher similarity to the user's question, which `user_embedding` represents as a vector.